Kwame is building a typed HTTP wrapper for his logistics company's Claude integration. For each call he has to mark which headers are mandatory and which may be omitted, and he has reached the function that removes a customer's record.

For the Claude API's Delete User Profile endpoint, `DELETE /v1/user_profiles/{user_profile_id}`, two endpoint headers are defined: `anthropic-version` and `anthropic-workspace-id`. Both are strings, and both are optional, so Kwame can model them as nullable string arguments. A typical direct request sets `anthropic-version: 2026-10-21`, and a typical request through Claude Platform on AWS also sets `anthropic-workspace-id`. Credentials are a separate matter: a call to `api.anthropic.com` carries the API key as `Authorization: Bearer $ANTHROPIC_API_KEY`.